**I always assumed that opening a background agent session after updating Claude Code means sitting through a restart. Is there any way around that?**

Claude Code removed that wait in version 2.1.163, released June 4, 2026. The release made background agent sessions update to a new Claude Code version in the background. As a result, opening one of those sessions after an update no longer waits on a cold restart, because the move to the new version happens before you open it. If you still remember the delay, it belongs to the behavior before 2.1.163. Running `claude --version` shows which version is installed on your machine.